**Does my model keep its cache when effort changes?**

With Claude Opus 5, 5.5 or 5.6, Claude Sonnet 5.5 or 5.6, Claude Fable 5.1 or 5.2, Claude Mythos 5.1 or 5.2, or Claude Haiku 5.5 (thinking on only), it can. Altering top-level `effort` on the Claude API always invalidates the messages cache, but these models accept the new value after the cached prefix, under the beta `mid-conversation-output-config-2026-07-01`. The form is a system message added to `messages[]`:

```json
{"role": "system", "content": [], "output_config": {"effort": ...}}
```